Giving extra keys a schema of their own, as in the following object, causes a 400 error in Claude structured outputs, whether for JSON outputs or a strict tool:

```json
{
  "type": "object",
  "properties": { "name": { "type": "string" } },
  "additionalProperties": { "type": "number" }
}
```

The rest of the basics are open to you: the types string, integer, number, boolean, null, array, and object, plus `required` and a `default` on any supported type. The fix here is `"additionalProperties": false`, the setting that objects must have. Claude 5.5 and earlier models follow different rules in some cases.